**Finding out what regulators have published since the last check**

A lawyer who wants only the new regulatory developments that pass their own test of what is material, sorted into materiality tiers, can get that report from a skill in Anthropic's claude-for-legal repository on GitHub. The skill pulls the regulatory feeds, applies the user's materiality threshold and outputs what remains. Its argument hint, `[optional: --since DATE]`, shows that a date may be supplied but is not required. The skill is `reg-feed-watcher`, and it belongs to the regulatory-legal (Regulatory Counsel) plugin.